Low power is the reason a threshold of P < 0.10, looser than 0.05, counts as suggestive evidence that a treatment acts differently across subgroups. The p-value belongs to the interaction term in this model:

```
Outcome = Treatment + Subgroup + Treatment×Subgroup + [Covariates]
```

For a visual check of consistency, a forest plot sets the overall treatment effect beside every subgroup's estimate, given as a mean difference, OR (odds ratio) or HR (hazard ratio) with its 95% CI. Both tools make up the subgroup analysis method in section 9.4.7 of Anthropic's clinical-trial-protocol skill (life-sciences repository).